Lena runs the monitoring stack for a public health lab. Records from many systems land in one collector, and she has been writing filter rules to thin out desktop app events and to guess which records belong to her lab. She would sooner control both at the point where records are sent.

Release 2026.08.24.1 of Claude for Government added two settings under Config > Compliance and telemetry that fit:

- "Application event level (Claude Desktop)" chooses how much of Claude Desktop's application event log goes to the telemetry collector.
- "Telemetry resource attributes (Claude Desktop)" adds her own labels to every record.

She can pick an event level to control volume and add a label that identifies the lab. Label values should stay short: release 2026.09.02.1 made the attributes setting refuse values over 255 bytes, where a space or an accented letter counts as three or more bytes.